**Do workflow runs spend the session's budget?**

Yes. In a Claude Managed Agents multiagent session (beta), the model requests made by a dynamic workflow run, a job the agent fans out over threads, go into the session's usage total and count against its budget. A dashboard that tries to read spending from the run's own events will come up empty, as those events have no usage figures. The data sits one level down, in the `usage` that each of the run's threads reports.